A developer of a gardening advice app collects very little at signup. He wants Anthropic to tell his customers' traffic apart but expects to need a long form first.

User profiles on Claude Platform, which attribute API traffic to individual end customers, demand almost nothing. All fields of `POST /v1/user_profiles` are optional, with one exception: an end customer who buys API access from you must have `access_type` set to `passthrough`. His customers use his product, so he can omit it and get the default, `application`.

If he has more details, the request accepts `name` and `metadata`, plus these fields inside `external_user_details`:

- `entity_type`
- `country`
- `reference_id`
- `onboarded_at`
- `account_status`
- `name_hash`
- `email_hash`

He can send only those he knows, such as `reference_id` and `country`, and leave the others out.